`prefix_diff.py` is a Python script in the Claude API preserved-thinking migration workflow. It reads one captured conversation, stored as a `.jsonl` file with one request body per line in send order, and compares each request with the next to find edits to content that was already sent. Such edits matter on models with preserved thinking, including Claude Fable 5.2, Claude Mythos 5.1 and Claude Haiku 5.5, where changing an earlier turn invalidates every `thinking` block after it.

```text
python3 shared/preserved-thinking-migration/prefix_diff.py captures/conversation-0001.jsonl
```